**How to compile a policy and read the result**

This how-to follows the Python notebook in the Claude Cookbook guide "Content policy enforcement with Claude". It needs Python 3.10+ and an Anthropic API key in `ANTHROPIC_API_KEY`.

**1. Gather three inputs.** `policies` is the policy prose as text, `schema` is the extraction schema of typed content fields, and `context_schema` describes placement context such as country, state and channel. The prompt sent to Claude includes both schemas along with the rule-format spec and its six compilation rules.

**2. Compile and print the attempts.**

```python
compiled, attempts = compile_policies(policies, schema, context_schema)
for a in attempts:
    status = "clean" if not a["problems"] else json.dumps(a["problems"])
    print(f"round {a['round']}: {status}")
```

Every item in `attempts` has a `round` number and the `problems` that validation found in that round.

**3. Inspect `compiled`.** It holds `rules`, the checks that the engine runs; `derived_fields`, the model-judged booleans that some rules need; and `uncompilable`, the clauses that produced no rule.

**4. Read the uncompilable list.** Each entry has a `policy_ref`, the `policy_text` and a `reason`:

```python
for u in compiled.get("uncompilable", []):
    print(u["policy_ref"], u["policy_text"], u["reason"])
```

In the run published with the guide on August 13, 2026, the ad creative acceptance policy came back clean in round 0 and produced 22 rules, 6 derived fields and 2 uncompilable clauses. Both uncompilable entries came from gambling clause 1.2. The gaming-license requirement needed an external lookup. The phrase "21+ preferred" expressed a preference and not a requirement, which left no violation to test. That policy is made up, so its rules should not be used as compliance guidance.